Viktor writes proofs in Lean and often pastes snippets into Claude Code that open with a doc comment, `/--`. His colleague Ines, a sysadmin, begins questions with a file location. Both have a habit of typing a filler word first, fearing that a leading slash will be read as a command and rejected.

They can drop the habit in these cases. Claude Code doesn't treat every prompt that starts with `/` as a command. It sends the prompt to Claude as a normal message when the first word after the `/` starts with punctuation, as `/--` does, or when it is a path. Ines can submit this directly:

```text
/var/log/syslog has repeated errors, what do they mean?
```

A name like `/hepl` meets neither condition, so in an interactive terminal session it still produces `Unknown command`.